**What's the minimum JSON I have to send to create an organization webhook endpoint in the Claude API?**

Two fields are required in the body of `POST /v1/organizations/webhooks`. `enabled_events` is an array of the event types to deliver, and it must list at least one. `url` is the HTTPS address that deliveries go to, a string with a minimum length of 1.

```json
{
  "enabled_events": ["external_key.failed"],
  "url": "https://example.com/anthropic-webhooks"
}
```

You can add two optional strings: `name`, a short label, and `description`, for notes about the endpoint. The operation is in beta, so send `anthropic-beta: webhooks-2026-10-07`. It works only once Anthropic has turned the feature on for your organization, and not for organizations with HIPAA readiness enabled.